The `stop_reason` values to expect after porting from Text Completions to Messages in the `anthropic` Python SDK 1.x are partly familiar and partly new:

| Value | Status after the port |
|---|---|
| `"stop_sequence"` | carries over |
| `"max_tokens"` | carries over |
| `"end_turn"` | new, reports a normal completion |

Existing comparisons against the first two strings can stay as written. Logic that has to recognize a reply that finished normally should compare against `"end_turn"`.